# Questions and Answers: Consent and Boundaries in the Morning Plant Pulse

*Does the overnight run ever stop for approval?*

No. The `morning-plant-pulse` skill in Anthropic's Claude for Manufacturing plugin has no approval gates, which are pauses for a person's consent, and their absence is deliberate. The chain only reads and does not write to any system of record. According to the skill, that is the whole reason it can be scheduled.

*The report proposes reschedule moves. Does it make them?*

It does not. Reschedule proposals are drafted for the scheduler and are never applied. The general rule is that anything needing a gate does not belong in this chain.

*Can the run correct the plant's `## Plant context` block?*

That block, from which an unattended run takes its production-day range, is never touched by this chain. A change to it requires two turns and an approval, and during an unattended run there is nobody to approve.

*Whose name goes on an approval?*

The skill tells Claude to ask for the name on an approval and never to take it from the account. This is one of three reply rules that the skill draws from the plugin's shared `replies.md` file.

*What are the other two rules?*

One concerns handoffs: a record passed to another skill is saved and summarised, and it is never pasted as raw YAML. The other concerns memory: memory blocks are written where the plant's memory lives.